**Is `content` really meant to be a list?**

*Every search result example I've copied has exactly one text entry. Is that a limit, or can I add more?*

You can add more. In the Claude API, the `content` field of a `search_result` block is an array of text blocks, and all of them share the result's `source` and `title`. A guide with three topics fits in one result:

```json
{
  "type": "search_result",
  "source": "https://docs.company.com/api-guide",
  "title": "API Documentation",
  "content": [
    { "type": "text", "text": "Authentication: All API requests require an API key." },
    { "type": "text", "text": "Rate Limits: The API allows 1000 requests per hour per key." },
    { "type": "text", "text": "Error Handling: The API returns standard HTTP status codes." }
  ],
  "citations": { "enabled": true }
}
```

With citations enabled, a Messages API citation can then point to an individual block by its index.